**Does MFA work with Claude's Microsoft 365 connector? Ours only targets certain apps.**

Multi-factor authentication (MFA) is supported, and it's enforced when the member signs in to connect. A policy like yours may not cover that sign-in, though. An existing MFA policy can miss the connector sign-in if it targets specific applications or has conditions that can skip MFA there.

In that case, create a separate Microsoft Conditional Access policy with no conditions that requires MFA for the two Claude applications of the Microsoft 365 connector.